An Anthropic engineer said they mainly use AI where they already know what the answer should be or look like, and that they built this ability by doing software engineering "the hard way." The remark supports a broader claim: people stay central as AI grows more capable, with their job moving away from writing code and toward reviewing, directing and validating what AI generates. Anthropic makes that argument in its 2026 Agentic Coding Trends Report.